The `Review` sheet is the main grid of the Excel workbook produced by the tabular-review skill in Anthropic's corporate-legal plugin. Row 1 is a merged cell carrying the work-product header, taken from the `## Outputs` part of the plugin config. Row 2 holds the column labels, and each document gets one row from row 3 onward. Column A gives the document name or path; columns B onward hold one column per schema column, in schema order.